`organization_id` holds the organization setting of a profile, the named sign-in record in the Claude Platform `ant` CLI, and `ant profile set` can write it.

```bash
ant profile set organization_id <value> --profile other-ws
```

A profile otherwise keeps the organization chosen at its first sign-in, so working in another one means changing this key and signing in again with `ant auth login`, or using a new profile. The same subcommand also writes `scope` and `client_id`.